**Before I put a figure into a deck, I like to check it against the original. With the Euromonitor Passport connector for Claude, I can trace a number back to Passport, correct?**

Correct, according to the Euromonitor Passport listing in the Claude marketplace. The listing states that "every response includes traceable citations to Passport sources." A traceable citation is a reference the user can follow back to the underlying Passport source, which is the Euromonitor International material the answer drew on. The listing describes doing so as the way to validate every figure before using it, and it presents the citations as a benefit under the phrase "Share with confidence".